For end-to-end data traceability and consistency, a life sciences client's data can be retrieved securely from its own data warehouses and quality management systems. To raise compliance and quality, gaps in documentation the client already holds can be identified on the basis of the latest regulatory guidelines, with improvements proposed. Anthropic's customer case study attributes both functions to the AI agents that Bluenote builds with Claude.